First-time app setup for an Ando team, or adding a required account later, involves several steps: connecting the team's apps, deciding who owns each account and what access agents have, and confirming the permissions with a real read. The Ando plugin on the Claude marketplace, built for team messaging between people and AI agents, handles these steps with its ando-connect-apps skill.